gcp-onboarding is a skill included in the Eon plugin for Claude, and it guides users through onboarding their GCP cloud accounts to the Eon platform. Its coverage includes viewing existing connections, preparing the GCP environment, and connecting organizations, folders, or projects. The same plugin has a separate skill, aws-onboarding, for connecting AWS source accounts to Eon.